Halfway through a long planning conversation, a travel agency's backend learns that one hotel is fully booked. The developer, Amara, has been pasting such notices into the customer's own message, and she wants them to come from the application and stay in force.

A system message event fits, in Managed Agents sessions on Amazon Bedrock (beta). It supplies privileged context for the turn it accompanies and every later turn. It is appended to the session's system context as a `role: "system"` turn and does not replace the top-level system prompt.

She sends it through Send Events (`POST /anthropic/v1/sessions/{session_id}/events`) under these rules: a request holds at most one, it must be the last item in `events`, and it must come directly after the `user.message`, `user.tool_result` or `user.custom_tool_result` it accompanies. Only models that accept mid-conversation system messages support it.